Claude Mythos 5.1 has a base price of $10 per million input tokens and $50 per million output tokens, written as $10 / MTok and $50 / MTok, where MTok means one million tokens. Requests sent through the Batch API receive a 50% discount. That discount covers input and output alike. The model is available only to organizations verified through Anthropic's verification programs.